Priya is writing a small protocol server by hand, and her message loop replies to everything that arrives. A colleague reviewing the code points out that some incoming messages only announce something and aren't asking for an answer.

Those messages are notifications in the Model Context Protocol (MCP), specification version 2026-07-28. A notification is a one-way JSON-RPC message, and it can travel in either direction: client to server or server to client. Whoever receives one MUST NOT send a response to it.

Priya's fix is to branch her loop. Requests, which go from client to server to start an operation, get a result or an error. Notifications get processed silently. When her own server emits a notification, she shouldn't wait for a reply either, since the client is forbidden to send one.